**Confluence Cloud v1 user endpoints: `/user`, `/user/bulk`, `/user/memberof`**

Three v1 endpoints of the Confluence Cloud REST API take an `accountId` parameter. `GET /rest/api/user` fetches one user. `GET /rest/api/user/bulk` fetches multiple users, and its `accountId` value is a comma-separated list. `GET /rest/api/user/memberof` returns the groups that the given user belongs to. All three appear in the endpoint reference of the confluence-api skill in Anthropic's claude-tag-plugins repository.

```
GET /rest/api/user            param: accountId
GET /rest/api/user/bulk       param: accountId (comma-separated)
GET /rest/api/user/memberof   param: accountId
```